A QA lead wants a trustworthy way to decide whether a port matches the original, and she wants it ready before any translation starts. She also wants to know how well tested that method is.

Anthropic's Claude Code Migration Kit offers `prompts/00b-judge-setup.md`, which builds this judge before Step 1. It has three parts: categorize the tests, rewrite them for portability under adversarial review, and validate the result against both the original and deliberately broken code.

The kit's run notes attach a warning. They list the prompt as designed but not yet dogfooded: none of the kit's three test runs exercised it. The "validate against broken code" step in particular is new to the kit and unrun. The notes say to treat the prompt's output as a draft to debug until a future run dogfoods it.